An admin panel for a crossword publisher has a planned button labeled "Get files for this version," meant to fetch an earlier revision of the clue-style package uploaded for Claude. The publisher's developer needs the right route and wants to know whether it works on Microsoft Foundry, where the app runs.

The package is a custom Agent Skill, and the endpoint that downloads a skill version is:

```
GET /v1/skills/{skill_id}/versions/{version}/content
```

The path takes the Skill's `skill_id` and the `version` to download. Microsoft Foundry does not support this endpoint. Skills themselves are available on Foundry through the Messages API with all models, on Hosted on Anthropic deployments only, but the download call is excluded. For the Foundry app, the developer can back the button with the publisher's own stored copies of each version's files.